# Questions and answers about the Salesloft integration for Claude

**Where is it listed, and how is it described?**
It appears on the Claude marketplace at claude.com/marketplace/plugins/salesloft under the line "Query live data about deals, engagement, and pipeline".

**Is the data live?**
Yes, according to the listing, which opens with "Access your live Salesloft data directly inside Claude."

**Whose data does a user see?**
Only their own, by the listing's account. It describes the integration as secured with OAuth 2.0, an authorization protocol, together with role-scoped permissions, which are permissions that follow a user's role.

**How many tools come with it?**
The listing shows 14. In its alphabetical order they are:

- `account_by_id`
- `conversation_by_id`
- `conversation_recording_by_id`
- `conversation_transcript_by_id`
- `current_team`
- `current_user`
- `opportunity_by_id`
- `person_by_id`
- `search_accounts`
- `search_conversations`
- `search_opportunities`
- `search_people`
- `search_users`
- `user_by_id`

**Which of those names refer to users or teams?**
Three tool names mention users: `current_user`, `search_users` and `user_by_id`. One mentions a team, `current_team`. The other ten names concern accounts, conversations, opportunities and people.